An office administrator maintains a settings page that shows which mail rules are currently running. She typed the list into the page by hand, and it is wrong every time someone adds a rule.

The email-agent demo in the Claude Agent SDK demos repository (anthropics/claude-agent-sdk-demos) calls these rules listeners: TypeScript scripts that each export a configuration and a handler. Its design broadcasts the active listeners over WebSocket in one message:

```typescript
{
  type: "listeners_update",
  listeners: ListenerConfig[]
}
```

Each `ListenerConfig` carries an `id`, a human-readable `name`, an optional `description`, an `enabled` flag and the `event` that the listener watches, such as `email_received`. Her page can watch for messages whose `type` is `listeners_update` and draw the list from the `listeners` array, which removes the need for a hand-typed copy.